A finance partner at a consultancy notices that the cost figures developers see for their Claude usage don't reflect the company's negotiated rates. She also asks the platform team what happens to requests when the spending caps can't be checked.

Three optional sections of the Claude apps gateway's `gateway.yaml` deal with spend:

- `pricing` holds contracted rates and a multiplier, which apply to the spend meter and to the cost figures developers see.
- `enforcement` sets whether spend limits fail open or fail closed.
- `admin` covers Admin API auth and retention for spend limits.

The platform team enters the negotiated rates in `pricing` and agrees with her on the `enforcement` behavior. Because these sections are optional, any one they omit takes its defaults.